Two teams at an event ticketing company maintain admin tools, one in PHP and one in Go. Both are adding the step that connects a venue operator's own bucket to that operator's Claude Platform workspace, and a reviewer notices that they capitalize the field names differently.

Both are right. Attaching a bucket for Enterprise Frontier Safeguards (EFS) through the Admin API uses two fields whose names depend on the SDK:

| API field | Java, PHP | C#, Go |
|---|---|---|
| `transcripts_storage` | `transcriptsStorage` | `TranscriptsStorage` |
| `safeguards_storage` | `safeguardsStorage` | `SafeguardsStorage` |

The PHP tool starts each name in lowercase, as Java does, and the Go tool starts with a capital, as C# does. When EFS is turned on in a workspace already linked to one customer's user profile, both fields point to the same bucket, in the request that also turns off Anthropic Human Review.